Before letting an outsider's code run in the project's automation, Hana wants two answers: what will be checked, and what access the run will have.

Hana maintains Claude Code Action, the Claude Code action for GitHub pull requests and issues in anthropics/claude-code-action. The contributing guide covers both points for pull requests from forks whose author does not have write access. The workflow file `ci.yml` runs the tests, the type check and the format check. A contributor runs the same three kinds of check locally before pushing:

```bash
bun test
bun run typecheck
bun run format:check
```

On access, the guide says that when a maintainer selects **Approve and run** on such a pull request, GitHub gives these runs a read-only token and no secrets. The guide still puts a review of the changes, including workflow files and test scripts, ahead of that approval.